**The 5-minute prompt cache without long pauses (Claude Sonnet 5.5)**

The 5-minute setting is the shorter of two prompt cache durations on the Claude API, and writing to it costs less than writing to the 1-hour cache. Anthropic compared both on a 20-issue triage job using Claude Sonnet 5.5 on the Messages API, three runs per setup. With no pauses between turns, the 5-minute setting cost 19% less than the 1-hour setting on average, close to the roughly 20% that the higher 1-hour write price predicts. With 2-minute pauses, it cost 21% to 24% less in every run.